**Q: My worry with any AI-drafted earnings note is that it grabs the wrong quarter. What does Anthropic's earnings-analysis skill do about that?**

In its Data Collection phase, the `earnings-analysis` skill in `anthropics/financial-services` warns that training data is outdated and tells Claude to complete four steps in order before starting:

1. Check today's date and write it down.
2. Run a web search for "[Company] latest earnings results".
3. Confirm that the earnings release is within the last 3 months.
4. Verify that the transcript date matches the release date.

If the dates don't match, or if they are more than 3 months old, the skill tells Claude to search again. It also requires writing down the release date that was found.